**Q: What happens if I try to enable an archived federation rule for a workspace with the Claude API?**

The request fails with HTTP 400. The Claude API's beta Add Federation Rule Workspace endpoint, `POST /v1/organizations/federation_rules/{federation_rule_id}/workspaces`, rejects archived workload identity federation rules, so you can't enable one for a workspace through this call. If you get a 400 and your request looks otherwise correct, check whether the rule behind the `federation_rule_id` in your URL has been archived, and point the call at a rule that is not archived. The endpoint can also return the API's general HTTP errors, so read the response body too when you diagnose a failure.